A readable file name is something the developer opts into when attaching an upload to a Claude Managed Agents (beta) session. By default the file is named after its ID, at `/mnt/session/uploads/<file_id>`. To have it at `/mnt/session/uploads/reports/q3.csv` instead, with the `reports` directory created automatically, the TypeScript resource entry would be:

```ts
{ type: "file", file_id: file.id, mount_path: "/reports/q3.csv" }
```

The field is `mount_path`. It should be an absolute path, and it is always rooted under `/mnt/session/uploads/`.